Eight stages take an Android app from having no session to having finished with one on the Zoom Video SDK. The app fetches a token from the backend, initializes the Video SDK, joins the session and binds event listeners. It then starts local media, handles remote user/media events, leaves the session, and finally cleans up listeners and media. This flow is diagrammed on the Android Lifecycle Workflow page, part of the Video SDK skill in the Zoom plugin for Claude. Anthropic's knowledge-work-plugins repository on GitHub holds that plugin in its partner-built folder.